Which Slack conversation the Compliance API reports for a Claude Tag session follows an order of preference. The currently served thread, channel or direct message comes first, though nothing is reported while that thread still lacks a first message. Next is the last thread the session served, then the entire channel for which it was created. Whole direct messages are an exception, no longer being named after the session stops serving them. `GET /v1/compliance/apps/sessions/remote` puts this in each session's `slack` field.